`strict: true` on a tool definition counts as part of structured outputs on Claude Platform. In an organization that uses customer-managed encryption keys (CMEK), structured outputs are turned off for Claude Fable and Claude Mythos models, so this setting is turned off for them too. Other models are treated differently: the data that structured outputs store at rest is encrypted with the customer's key.